Reading back what an agent left in `/mnt/session/outputs/` takes one loop in the TypeScript SDK (`@anthropic-ai/sdk` >= 0.88.0). The loop runs after a Claude Managed Agents (beta) turn has completed in a cloud sandbox, walks the session's files, passes over the mounted inputs that share the list, and pulls each remaining body as text. The calls behind it are `client.beta.files.list`, filtered with `scope_id`, and `client.beta.files.download`.

```ts
const outputs: Record<string, string> = {};
for await (const f of client.beta.files.list({
  scope_id: session.id,
  betas: ["managed-agents-2026-04-01"],
})) {
  if (!f.downloadable) continue; // mounted input
  console.log(f.filename, f.size_bytes);
  const resp = await client.beta.files.download(f.id);
  outputs[f.filename] = await resp.text();
}
```